Amira, a veterinarian, keeps years of tax returns, brokerage statements and benefit estimates neatly sorted in one folder on her laptop. She wants Claude to stress-test her retirement plan, but attaching each file one at a time feels like a chore she has already done once by organizing them.

Claude Desktop removes that step. When financial documents are already on the computer, Claude Desktop can read them straight from a folder, so individual uploads are unnecessary. Amira gathers the tax returns, investment account statements, Social Security estimates and monthly expense breakdown in that folder, uses Claude Desktop, and describes what she wants to understand. Having the full set available also helps Claude Opus 5.5, which synthesizes across all the documents before building a model. She should review any strategy with a qualified financial professional before acting.